The treasurer of a literacy nonprofit is finalizing next year's budget when the staff mention new Claude tools for fundraising and hiring. She has two questions: does this need its own budget line, and does someone have to spend time installing it? Her organization is on Claude's Team plan, so the answer to both is no. The Claude for Nonprofits plugin, a set of skills and connectors built with about 30 nonprofits, is installed automatically for nonprofits on Team and Enterprise plans, and it comes at no additional cost. A larger nonprofit on the Enterprise plan gets the same terms. With nothing extra to buy or install, her staff can begin by asking Claude to map where the organization keeps its information, since the plugin's other skills build on that map.